When a Ruby application serves several users through the Anthropic Ruby SDK, each user needs a separate thread and separate objects to pass into it. The reason is that changing an object after handing it over can alter what a later request sends, even a request that resumes a turn automatically. No copy is made of what you pass. This applies to message threads (beta), the server-side conversations returned by `client.beta.messages.thread`.